**Before you click Create: three decisions behind a Claude Developer API key**

Tomás wants to try a local command-line tool against Claude for two weeks. He opens the API keys page of the Claude Console (`platform.claude.com/keys/api-keys`) to create a Developer API key, the secret that goes out with each request.

**Linked account.** This setting fixes the key's type. His own name yields a personal key, a service account yields a service account key, and **Not linked** yields a legacy workspace key. Tomás selects himself.

**Scope.** He wants the key limited to his team's workspace. A workspace-scoped personal key requires one of these: the Workspace Developer, Workspace Limited Developer, or Workspace Admin role there, or being an organization developer who is a member of the workspace. Organization admins qualify everywhere through their Workspace Admin role in every workspace. Tomás is a Workspace Limited Developer, so he can proceed.

**Expiration.** This choice deserves care, because it can't be edited once the key exists. The presets are 3 hours, 1 day, 7 days, and 30 days, and none equals two weeks, so Tomás enters a custom date and time 14 days out. He skips **Never**, which is intended for keys held in a secrets manager and rotated by their owner. Had his organization set a maximum expiration policy, **Never** would be absent, and his custom date couldn't exceed that maximum.

Fourteen days clears the 3-day minimum for a reminder, so Anthropic will email Tomás, the key's creator, before it expires. A key lasting less than 3 days would lapse with no such email.